# Claude Science Before and After the Move into Claude

Claude Science used to be a standalone desktop app. That app has closed, and Claude Science is now something you turn on inside Claude. Access to the standalone app ended on December 16, 2026, and on January 8, 2027 for Enterprise.

**Setup.** The old app was installed on macOS, Windows, or Linux. The current Claude Science is switched on at claude.ai/science. Team and Enterprise plans have one earlier step: an Owner must first turn it on in **Organization settings > Claude Science**, at claude.ai/admin-settings/claude-science.

**Where you work.** The desktop app was used on the computer or server where it was installed. Claude Science in Claude is available on the web, desktop, and mobile, and the same chats and projects appear on each. A researcher can start an analysis on the desktop and open that chat later on a phone.

**Where code executes.** The old app ran code on your computer or a Linux server, and on any remote compute you had connected. In Claude, the default location is the cloud. You can instead run code on your own computer, server, lab machine, or cluster.

**How results reach other people.** With the old app, you downloaded files and sent them. In Claude, you share a link to a result. On Team and Enterprise plans, you can also share analyses with teammates.

| Area | Desktop app (closed) | Claude Science in Claude |
| - | - | - |
| Setup | Installed | Turned on |
| Access | The machine where it was installed | Web, desktop, mobile |
| Default compute | Your computer or a Linux server | The cloud |
| Sharing | Downloaded files | A link to a result |